Tomás is a designer who edits his team's front-end code with Claude but avoids the command line. A colleague keeps telling him about a bundle that adds several capabilities at once, and he assumes he'd need a terminal to get it. That bundle is a Claude Code plugin: a reusable package that can add skills, agents, hooks, MCP servers, and LSP configurations to Claude Code. Rather than setting each of those pieces up separately, he installs the package that contains them. No terminal is required, because the Claude Desktop app can install plugins itself. In a local or SSH session in the Code tab, the **+** button beside the prompt box leads to the plugin browser. Plugins aren't available in WSL sessions.